**Why every linked customer might be asked to approve twice**

Picture a product with many customers already linked through Claude Platform's beta Linked billing, whose team now wants refresh tokens. Each of those customers must go through approval once more to grant one, although none of them has to be unlinked beforehand. The extra approvals come from timing alone. Had the team turned on **Offline access**, which allows the `offline_access` scope, before customers linked, the refresh tokens could have been requested at the first approval.